**Questions and answers on GPLv3 for authors and copyright holders**

The answers below come from the GNU General Public License v3.0 (GPLv3) of 29 June 2007. THIRD_PARTY_NOTICES.md in the anthropics/skills GitHub repository reproduces the whole license because it lists FFmpeg 7.0.2, a third-party component that may be contained in portions of the product, under those terms.

*Can the license text change after version 3?*
Section 14 allows the Free Software Foundation to publish revised or new versions, each with its own distinguishing number. They will stay similar in spirit to the present version but may differ in detail to address new problems or concerns.

*Does an author take on new duties when a licensee follows a later version?*
No additional obligations fall on any author or copyright holder as a result of that choice, even though the later version may give the licensee additional or different permissions.

*Is a copyright holder liable if the program loses a user's data?*
Section 16 excludes liability for general, special, incidental or consequential damages from using the program or being unable to use it, and it names lost or inaccurate data. The exclusion also covers other parties who modify or convey the program as permitted, and it applies even after advice that such damages were possible. It gives way when applicable law requires liability or when liability is agreed to in writing.

*Does anyone besides the author need to sign something?*
The appendix advises getting an employer (for someone who works as a programmer) or a school, if any, to sign a "copyright disclaimer" for the program, if necessary.

*May the program be built into proprietary software?*
The GNU General Public License does not permit that. Authors of subroutine libraries who want to allow proprietary applications to link are directed to the GNU Lesser General Public License, after first reading https://www.gnu.org/licenses/why-not-lgpl.html.